`HTTP 413` · `1.3 MB` on the Claude Enterprise Inference hooks settings page reads as a pair: your AI security server replied with status 413, and the request body that Anthropic sent it measured 1.3 MB. Seeing the returned status beside the body size helps when a server turns away large requests. These values can appear under **Recent errors** on entries for non-200 answers, whose error type is `DlpWebhookStatusError`.